`temperature`, `top_p`, and `top_k` are the Claude API's sampling parameters, and they can return an error when sent to Claude Haiku 5.5. This is one of the breaking changes from Claude Haiku 4.5. The required action is to omit all three from requests, so code carried over from Claude Haiku 4.5 should have these fields removed before it targets Claude Haiku 5.5.